**Specification: columns for an internal Managed Agents dashboard**

This dashboard shows one row per Claude Managed Agents session. A session is a running agent instance inside an environment, and every column below comes from the session object that the API returns.

| Column | Field | Rendering rule |
|---|---|---|
| Session | `id`, `title` | Show the human-readable title and key the row on the unique ID |
| State | `status` | Four badges: `idle`, `running`, `rescheduling`, `terminated` |
| Started, last change | `created_at`, `updated_at` | Parse as ISO 8601 |
| Environment | `environment_id` | String |
| Agent | `agent` | Object holding the agent configuration |
| Attachments | `resources` | Array of files, repos and memory stores |
| Tags | `metadata` | At most 8 user-provided keys |
| Web requests | `usage.server_tool_use` | Web search and web fetch request counts |
| Cost | `usage.list_cost` | See below |
| Busy time | `usage.active_seconds` | See below |

We omit `type`, since its value is always `"session"`.

**Cost.** `usage.list_cost` has the shape `{amount, currency}`. The amount is an integer string in minor units (cents), so the renderer parses it and divides by 100: "500" displays as $5, never $500. The column header reads "Cost at list rates", because the figure is cumulative consumption priced at public list rates. Token counts from the same cumulative `usage` object appear in a tooltip.

**Busy time.** The column answers how long the session had at least one thread running, which is what `usage.active_seconds` reports, with concurrent overlap counted once. The similarly named `stats.active_seconds` adds up each thread's time, so it belongs in a separate column labeled "Thread time" if we add it later.